**Surely a bulk PDF update is simple enough for Claude to do in one pass? My Agent Skill just copies spreadsheet values into form fields.**

It is riskier than it looks. Take a form with 50 fields to be updated from a spreadsheet. With no validation, Claude might refer to fields that don't exist, create values that conflict with each other, miss required fields, or apply updates incorrectly. The remedy is an intermediate plan file. Have Claude record the intended updates in `changes.json`, run a validation script on that file, and apply the changes to the PDF once the plan has been validated. The Skill's workflow then becomes analyze, create the plan file, validate the plan, execute, and verify.